**Chat UI goes blank for ages during Sonnet 5.5 tool loops. Has the model stopped narrating?**

Probably not; your client may simply have nothing visible to render. Claude Sonnet 5.5 writes notes for the user between tool calls, and on the Claude API any note longer than a sentence or two comes back as a progress-update `thinking` block. With adaptive thinking and `thinking.display` left at its default, `"omitted"`, that block's text is empty. A client that draws only `text` blocks can then appear silent for much of a long agentic turn.

The gap matters most where someone watches the work live, as in a chat interface. To fill it under adaptive thinking, set `display` to `"updates"`, send the `thinking-display-updates-2026-08-18` beta in the `anthropic-beta` header, and render the `thinking` blocks that contain text.